# First draft or update: two paths through Mode 4 of the internal-investigation skill

In Anthropic's claude-for-legal repository, the employment-legal plugin handles investigation memos through Mode 4 of its internal-investigation skill. The command `/employment-legal:investigation-memo` starts it, as do the phrases "draft the memo" and "update the memo". What Claude is told to do next depends on whether a memo already exists.

| | No memo yet | Memo exists |
|---|---|---|
| What Claude reads | The full investigation log | The memo and the log |
| First check | Whether the record is ready | Which entries are new |
| Message to the attorney | A warning if the record is not ready | A change report and a question |
| Result | A complete draft | Marked revisions, with prior drafting preserved |

On the first-draft path, readiness has three parts. Each open issue needs at least one entry, the complainant and the respondent must both be represented in the log, and the sources checklist must have been reviewed with high-priority open items flagged. Drafting waits until all three are complete.

On the update path, Claude identifies additions by comparing each entry's `date_logged` value with the memo's last-updated date. It then reports in this form:

```
Since the last memo draft ([date]), the following has been added to the log:

[N] new entries
New issues: [any]
New conflicts: [any]
Resolved gaps: [any]

Sections that need updating:
  Factual findings: [which issues are affected]
  Credibility: [any new credibility-relevant entries]
  Conclusions: [any findings that should be revisited]
  Appendix A: [N] new chronology entries
```

After the report comes the question, "Want me to update the full memo, or just the affected sections?" Changed sections carry the mark `[UPDATED: date]` until the attorney reviews them.